The New project folder picker in Cowork changed its default location in Claude Desktop v1.11187.4, released on 2026-06-05. Earlier versions defaulted to `~/Documents`. From that release on, the picker defaulted to the user's Claude data folder, at the path `~/Claude/Projects`, when a new Cowork project was created.